Phrases like "Cancel anytime", "Free for 14 days" and "No credit card required" serve to lower the perceived risk of acting on a call to action. Urgency is a separate lever with a condition attached: a line such as "Limited spots available" is for cases where the urgency is genuine. Both pieces of advice come from the content-creation skill in the marketing plugin of Anthropic's knowledge-work-plugins GitHub repository.